**Collecting an agent's finished work**

A client that uploads a draft to a self-hosted Claude Managed Agents server can see it in a file listing, inspect its metadata, or remove it, yet it can't retrieve the draft's contents again. Retrieving the revised version is supported, provided that the agent saves it to the right place in its sandbox. The server tells the agent about that place, and the preview Files API lets clients download what is written there: `/mnt/session/outputs`.